# Worked example: reading the `ZoomSDKProvider` configuration line by line

The partner-built Zoom plugin in the GitHub repository anthropics/knowledge-work-plugins shows, in the React Native setup guide of its Meeting SDK skill, how to initialize the Zoom Meeting SDK. The step is titled "Initialize provider" and consists of this code:

```tsx
import { ZoomSDKProvider } from '@zoom/meetingsdk-react-native';

<ZoomSDKProvider
  config={{
    jwtToken: '<MEETING_SDK_JWT>',
    domain: 'zoom.us',
    enableLog: true,
    logSize: 5,
  }}
>
  <App />
</ZoomSDKProvider>
```

The opening line is a named import. It takes `ZoomSDKProvider` from `@zoom/meetingsdk-react-native`, the React Native wrapper package for the Meeting SDK. The provider element then encloses `<App />`, which makes the application its child.

One prop is passed, `config`, and the example gives it four entries. Two are strings: `jwtToken`, where the placeholder `<MEETING_SDK_JWT>` stands for the Meeting SDK JWT, and `domain`, whose value is `'zoom.us'`. One is a boolean, `enableLog: true`. The last is a number, `logSize: 5`.

In the guide's sequence this is step four of five. It comes right after a step on aligning platform SDK versions, which warns that the wrapper does not bundle the native iOS/Android Meeting SDK artifacts for all workflows and says that wrapper and native Meeting SDK versions should stay aligned. The app that `<App />` represents is also subject to the guide's support boundaries: React Native support is currently documented up to `0.75.4`, and Expo is currently unsupported.